An infrastructure team puts its own `git` wrapper script on the machines that run Claude Code's self-hosted runner. The wrapper permits a short list of subcommands and clears the environment before calling real git. Its maintainer is preparing a runner upgrade and wants to know whether the script still fits.

It needs changes. Claude Code 2.1.348 (December 15, 2026) made a breaking change to what the runner's git reads without workspace trust require from a custom `git` wrapper. The wrapper must:

- allow `--exec-path`, `rev-parse` and `config`
- pass on `PATH` and the `GIT_*` variables

She adds those three items to the wrapper's allow list and changes the step that clears the environment so that `PATH` and every variable beginning with `GIT_` reach the real git. That update belongs before the move to 2.1.348 or later.